**Our company has a Claude Console account for API work. Can I use the Plugins API from there to check Plugin installation settings?**

No. The Plugins API, including calls such as `GET /v1/organizations/plugins/{plugin_id}/installation_settings`, is available only to Claude Enterprise organizations. Claude Platform organizations, the ones you manage in Claude Console, do not have access to it. A second exclusion applies as well: the Plugins API is not available to organizations with HIPAA readiness enabled. To use it, you therefore need a Claude Enterprise organization that does not have HIPAA readiness enabled. If your company has both kinds of organization, make the calls for the Claude Enterprise one.